A restaurant booking startup is retiring a project and needs to empty the lists of repositories its Slack assistant works on. Its tooling is a mix of Go services, a Java admin app, and shell scripts.

Each tool can call Update Bundle Repositories from the Claude Tag API, which is in beta and open only to Claude Enterprise organizations. To clear either list of a Claude Tag Bundle, send the client's empty list. That is `[]` in general, `[]string{}` in Go, and `List.of()` in Java.

The CLI has one flag per list: `--repository '[]'` clears the write access list, and `--read-only-repository '[]'` clears the read-only list. In JSON, clearing both looks like this:

```json
{"repositories": [], "read_only_repositories": []}
```

Claude can still keep access in some ways afterward, for example through another Bundle.